**How do I control which folders Claude's browser agent can upload from, and whether download paths get exposed?**

Both are set through `file_policy`, a constructor option of the browser toolset class in the Python SDK. In the TypeScript SDK it is named `filePolicy`. The option covers upload roots and download path exposure, and like every option on these beta classes it has to be passed when the instance is built, because it can't be changed later.

It applies to the browser toolset only. The computer toolset class has no file policy, as its options are limited to `configs`, `confirm` and `tool_configs` (`toolConfigs`). For a desktop, limit file access through isolation: a dedicated, minimal-privilege container or VM with no credentials and no host mounts.